Late on a Friday, a freelance web developer opens an error report for a client's booking site. The report holds plenty of data, but he cannot tell which part points to the cause, and he wonders whether something can read it all for him.

Sentry, the software monitoring platform, has an AI debugging agent for this called Seer. According to Anthropic's case study, when Seer launched it used Claude to do three things: analyze Sentry's telemetry, identify root causes and suggest code fixes. Telemetry here means the context Sentry provides for each error, such as stack traces, profiling data, trace connections, logs, spans and metrics.

The case study says developers at every level got faster. At launch, Seer stopped at a diagnosis and a suggested fix; Sentry later used Claude Managed Agents to extend it to opening pull requests.